**Which URL names which coding system in FHIR**

A coded value in a FHIR resource carries a `system` URL that says which coding system the code comes from. The URL `http://loinc.org` marks a LOINC code, and `http://snomed.info/sct` marks one from SNOMED CT. RxNorm codes use `http://www.nlm.nih.gov/research/umls/rxnorm`, while ICD-10 codes use `http://hl7.org/fhir/sid/icd-10`. These four URLs are listed in the fhir-developer skill, the FHIR API development guide that ships in Anthropic's Claude for Healthcare plugin (repository anthropics/healthcare).